**Publishing option: "Off"**

"Off" is the Publishing option that removes the "Publish to org" button for users in a Claude Team or Enterprise organization, so they don't see a way to submit skills or plugins to the organization library. It does not restrict owners, who can still add skills and plugins to the organization directly. The option sits on the "Policy" tab of Organization settings > Plugins & skills.